**Q: How does the scientific-problem-selection skill compare one research idea with another?**

A: Ideas are placed on two axes. The X-axis is likelihood of success, and the Y-axis is impact if successful. An idea that sits further right is more feasible, and one that sits higher is more impactful. This skill, from the Bio-Research plugin in Anthropic's knowledge-work-plugins repository, treats an idea's position as something that can change: its component skills are designed to help move ideas rightward, toward greater feasibility, and upward, toward greater impact.